Breaking out of a Python event loop at the right moment requires knowing how many workflow runs are unfinished. In Claude Managed Agents (beta), a run is one execution of a program that the agent wrote to run many agents. Record each run when `workflow_run.created` arrives, remove it on `workflow_run.status_ended`, and stop on an `end_turn` idle, not caused by your own request, only when nothing is left. A dict such as `open_runs` holds that state, and the second argument to `pop` falls back to the run ID when no entry exists.

```python
open_runs: dict[str, str] = {}  # workflow_run_id -> run name

with client.beta.sessions.events.stream(session_id) as stream:
    for event in stream:
        if event.type == "workflow_run.created":
            open_runs[event.workflow_run_id] = event.name
        elif event.type == "workflow_run.status_ended":
            name = open_runs.pop(event.workflow_run_id, event.workflow_run_id)
            print(f"Run ended: {name} ({event.result.type})")
        elif event.type == "session.status_idle":
            if event.stop_reason.type == "end_turn" and not open_runs:
                break
```